Before writing orchestrator code that executes authenticated calls for an agent, see whether Claude Managed Agents can already keep the secret hidden. In a cloud environment it can place a meaningless stand-in value in the agent's shell and swap in the true value at egress, so the shell never holds the real key. Self-hosted sandboxes lack this support for now. The feature is the vault `environment_variable` credential, and it takes precedence over a host-side custom tool whenever it suits the client and the secret.